`claude-fable-5`, `claude-mythos-5`, `claude-opus-5` and `claude-sonnet-5` are the plain version 5 models on the Claude API, meaning their version has no number after the 5. Each is Active, takes up to 1M tokens of context and produces up to 128K output tokens. Access to `claude-mythos-5` is confined to verified organizations. Haiku is absent from this group: no plain version 5 Haiku is among the current models, and the family's 5-series entry is Claude Haiku 5.5, `claude-haiku-5-5`.